Arranging projects by dragging them or sorting them A→Z became possible in the Claude Code sidebar of Claude Desktop on 2026-06-05. Reading and copying got easier on the same date: inline and block math expressions rendered, triple-clicking selected an entire code block, and right-clicking offered to copy a code block or inline code. Those three reading and copying changes applied to Claude Code transcripts, and all of these additions shipped in v1.11187.4.